A research operations lead named Kwame keeps his study in three places: a tracker in Airtable, transcript docs in Google Drive and a Miro board for workshops. After every study he copies text between them, and quotes lose their link to the session they came from.

Claude Cowork can work with those systems directly through connectors. Kwame adds one connector for each tool that he wants Claude to use, and he controls permissions and access.

- **Airtable** lets Claude read the research tracker, so findings, participants and tags stay linked to the source sessions.
- **Google Drive** lets Claude read transcript docs from the study folder and write the findings doc back.
- **Miro** is optional. It lets Claude drop the themes onto a board as sticky clusters for the workshop debrief.

For a study with no workshop, he can leave Miro out.